The tool search tool enables Claude to dynamically discover and load tools on demand from large tool catalogs. Anthropic launched it in beta on the Claude API on November 24, 2025, the same day as Claude Opus 4.5. On February 17, 2026, the tool search tool stopped requiring a beta header.